`UpdateSkill` authorizes two routes on Claude Platform on AWS, and both act on skill versions: `POST /v1/skills/{id}/versions` creates a version, and `DELETE /v1/skills/{id}/versions/{version}` deletes one. Neither `CreateSkill` nor `DeleteSkill` applies to them, since those IAM actions map to `POST /v1/skills` and `DELETE /v1/skills/{id}`. A principal granted `aws-external-anthropic:UpdateSkill` so that it can publish versions can also remove them.